**Added my KMS key in the Claude Console. How do I know Anthropic can reach it?**

Run the check yourself, since verifying is its own step on Claude Platform. Find your customer-managed encryption key (CMEK) in the **Encryption keys** list on the Claude Console's Data retention page and click **Verify** beside it.

A passing check displays **Connected**. A failing one displays **Connection failed**, and you should troubleshoot before going further. For a Google Cloud KMS key, one known cause is a missing label: verification fails unless the key has `anthropic-org-<ORGANIZATION_UUID>` set to `true`, with your Anthropic organization ID in lowercase. Once you see **Connected**, the next step is attaching the key to a workspace.